The `bearer` type of Claude Tag Bundle credential puts HTTP headers on Claude's request, overwriting any header that already has the same name. They are defined in `headers`, a list of objects that each need a `name` and a secret `value`:

```json
{"type": "bearer", "headers": [{"name": "Authorization", "value": "Bearer YOUR_TOKEN"}]}
```

Case is ignored in names, and no name may appear twice in one credential. The Claude Tag API is a beta for Claude Enterprise organizations only.